Looking for an environment variable to map model IDs for a gateway, or to add parameters or headers to a token exchange, will turn up nothing on a self-hosted Claude Managed Agents server. Those three maps go in the settings file: `compose.config.yaml` on Docker Compose, or the chart's `server.config` value on Kubernetes. Model IDs go in `inference.gateway.model_map`. Additional exchange parameters, no more than 16, go in `inference.credentials.exchange.params`. Additional token endpoint headers go in `inference.credentials.exchange.headers`. In the model map and the headers map, put every value in quotes, following the rule for `inference.headers`.